Lucía runs the tech side of a small bakery chain. Her agent calls a supplier's ordering service that expects its key in a request header, and she wants the real secret filled in there and not in the message body.

For Managed Agents vault credentials in the beta Claude API, this is set with `BetaManagedAgentsInjectionLocationParams`. The object says where in the outbound request the secret value may be substituted for its placeholder, the stand-in text that marks the secret's spot. It has two optional booleans. `body` substitutes when the placeholder appears in the request body, and `header` substitutes when the placeholder appears in a request header value.

For Lucía's supplier, the object looks like this:

```json
{
  "body": false,
  "header": true
}
```